**Activity Feed coverage of Security posture changes**

The Activity Feed in the Compliance API records Security posture attestation activities, but it does not record every change. Two consequences follow for anyone storing those activities. First, an attestation can predate the earliest activity that the feed holds for its security control. Second, a change occasionally has no activity of any kind, although this is rare.